**Annotated snippet: a startup check for Resumable Messages support**

Resumable Messages, which lets a turn pause and continue in a later request, is a beta feature with a fixed set of models and platforms. The Python below is application code that fails early on an unsupported configuration. The argument names and platform labels belong to the application and aren't API parameters.

```python
BETA_HEADER = "resumption-2026-10-08"

SUPPORTED_MODELS = {
    "claude-fable-5-2", "claude-fable-5-1", "claude-fable-5",
    "claude-mythos-5-2", "claude-mythos-5-1", "claude-mythos-5",
    "claude-opus-5-6", "claude-opus-5-5", "claude-opus-5", "claude-opus-4-8",
    "claude-sonnet-5-6", "claude-sonnet-5-5", "claude-sonnet-5",
    "claude-haiku-5-5",
}

def check_config(model, platform, govcloud=False, uses_converse=False):
    if model not in SUPPORTED_MODELS:
        raise ValueError(f"{model} does not support Resumable Messages")
    if platform in {"bedrock", "bedrock-runtime"} and govcloud:
        raise ValueError("Not available in AWS GovCloud")
    if platform == "bedrock-runtime" and uses_converse:
        raise ValueError("Use InvokeModel, not Converse")
```

**The model set.** It holds fourteen IDs: three Fable, three Mythos, four Opus, three Sonnet and one Haiku. `claude-opus-4-8` is the only entry whose version starts with 4, and `claude-haiku-5-5` is the only Haiku model.

**The GovCloud test.** Amazon Bedrock and Amazon Bedrock (bedrock-runtime) both offer the feature in beta, and both exclude AWS GovCloud, so the test covers the two labels.

**The Converse test.** On bedrock-runtime, InvokeModel is the only route to Resumable Messages. A client built on Converse can't use the feature there.

**Platforms with no test.** The feature is also in beta on the Claude API, Claude Platform on AWS, Microsoft Foundry, Claude Models on Google Cloud (Anthropic managed) and Claude Models on Google Cloud (Google managed). The constant `BETA_HEADER` records the beta header for the feature, `resumption-2026-10-08`.